**Finding out whether a gateway replica is overloaded**

Every Monday morning, engineers at Fatima's company complain that Claude feels sluggish. She runs several copies, or replicas, of the Claude apps gateway and suspects that one is holding more traffic than it can forward, but so far she has been guessing from complaints.

A replica sends 256 requests upstream at once. Claude Code 2.1.274 (September 17, 2026) made that limit visible in two ways. It added a gateway warning for when a replica has more requests open than those 256, and it added a log line at startup that shows the limit.

Fatima can read the startup line to confirm the number, then look for the warning during the Monday rush. The count applies to each replica, so a warning means that this particular copy had more requests open than it sends upstream at one time.